**Too many `cache_control` blocks after rebuilding a thread**

A request with `thread` set (beta header `message-threads-2026-08-12`) and five cache breakpoints gets a 400 error from the Claude API with this message:

```
thread: a maximum of 4 blocks with cache_control may be provided when `thread` is set. Found 5.
```

One way to hit it is to mark messages over many turns and then start a new thread from the SDK helper's params. The old markers go out unchanged, so remove enough `cache_control` breakpoints from the messages in `thread.params` to stay at 4 or fewer.